**`./agents/setup.sh` in the road trip planner**

`./agents/setup.sh` in Anthropic's road trip planner quickstart runs `ant apply` for four Claude Managed Agents resources (planner, reviewer, environment, vault) and creates the two credentials once. Re-running it applies edits to those four from their files but leaves live credentials alone, so a flipped `injection_location` survives. To rotate a vendor key, update the credential's `secret_value` with `ant beta:vaults:credentials update`, or run `./agents/teardown.sh` and set up again. Teardown archives sessions and everything in `claude-lock.json`, then removes that file.